**The 100-resource cap on External Storage per Workspace**

A Workspace on the Claude API can have at most 100 different External Storage resources attached across its whole lifetime. The count is not limited to what is attached now: a storage resource that was detached stays in the total until someone deletes it. Once the cap is reached, the beta Update Workspace endpoint responds with HTTP status 400, and `error.details.error_code` in the body reads `storage_attach_limit_reached`.